Human code review set the speed limit at Anthropic after most of its developers adopted agentic coding tools and ran multiple agents at once. To ease that limit, the company paired two kinds of automated review, agentic and deterministic, and kept human reviewers for code that is regulated or truly critical. Jason Clinton, Anthropic's Deputy CISO, described this in a July 21, 2026 article, writing that in his experience the most painful bottleneck of an AI-native transformation quickly turns out to be the test or CI (continuous integration) stage.